Jonas builds internal tools for a furniture manufacturer. He likes having Claude check his code for vulnerabilities before each commit, but he wants the check to suit his own projects better, and he has started drafting a separate scanning script to get there.

He may not need the script. The `/security-review` command in Claude Code, which runs an on-demand security analysis inside a session, can be customized for a developer's specific needs. Its configuration options are described in the GitHub repository `anthropics/claude-code-security-review`, in the README's part on the security review slash command:

```
https://github.com/anthropics/claude-code-security-review/tree/main?tab=readme-ov-file#security-review-slash-command
```

Jonas can look up the available options there and apply the ones that fit his work. He then opens a Claude Code session in his project and runs `/security-review`.